**Q: What key name does the Secret need, and is there a ready-made command? I manage the Secret myself for a Helm install of a Claude Enterprise MCP tunnel, and I have a new connect token in hand.**

The key is `connect-token`. This command prompts for the token, reads it silently, and stores it in a new Secret whose name carries a timestamp:

```bash
(
  printf 'Connect token: '; read -rs TOKEN; echo
  [ -n "$TOKEN" ] && printf %s "$TOKEN" |
    kubectl -n mcp-tunnel create secret generic "tunnel-connect-$(date +%Y%m%d%H%M)" \
      --from-file=connect-token=/dev/stdin
)
```

An empty entry creates nothing. On success, `kubectl` prints the new Secret's name, which is what you set in `tunnel.connectTokenSecret` after recording the old name. If your install has another install name, use it in place of `mcp-tunnel`.